**Four specimen eval cases for Claude apps, annotated**

An eval case is one input example that gets run through a Claude application and graded. Its contents are dictated by the flow's entry point (the function, endpoint or script that turns a request into output), not by a fixed schema. The field names below belong to imaginary apps.

**A headline writer**

```json
{"prompt": "Write a headline for this article about urban beekeeping."}
```

A bare prompt string is the simplest case and the one you will meet most often.

**A manual reader**

```json
{"prompt": "How do I descale this machine?", "file": "manuals/espresso.pdf"}
```

This app receives attachments, so the PDF travels with the case. Images would too.

**A running coach**

```json
{"profile": {"goal": "10k"},
 "memory": "Prefers morning runs.",
 "prefix": ["I ran 5k on Tuesday.", "Good. How did the pace feel?"],
 "prompt": "Too fast. What should I do tomorrow?"}
```

User metadata, summarized memory of past conversations and a conversation prefix all appear because this entry point reads them. Since the input is multi-turn, the team must also choose what to grade: the final response alone, every assistant turn separately, or the whole trajectory. The default is the conversation's outcome. Per-turn grading is reserved for when it is explicitly wanted, since a reply can earn a "good" while resting on an earlier turn that was wrong.

**A coding agent**

```json
{"prompt": "Make the failing test pass.", "image": "images/parser-bug"}
```

In an agentic flow the environment can be part of the input: a container image, a workspace or, as here, a path to a docker image.